A warehouse dashboard written in Go exposes a stock check as a tool on the Claude API. Its developer wants that tool callable from code running in the code execution tool, and he needs to know where to state who may call it.

The feature is programmatic tool calling, and in the Anthropic Go SDK its field is `AllowedCallers` on `anthropic.ToolParam`. The type is `[]string`, so he passes a slice holding the caller's name:

```go
{OfTool: &anthropic.ToolParam{
    Name:           "check_stock",
    InputSchema:    anthropic.ToolInputSchemaParam{Properties: map[string]any{"sku": map[string]any{"type": "string"}}, Required: []string{"sku"}},
    AllowedCallers: []string{"code_execution_20260120"},
}},
```

A bare string won't fit the field, even for one caller. No beta header is involved. The same `Tools` list also declares `CodeExecutionTool20260120Param`, the code execution tool that accompanies any tool setting `AllowedCallers`.